`GET /v1/organizations/rbac_groups` is the List RBAC Groups endpoint of the Claude API, and it belongs to the beta organization part of the API reference. A call to it returns the RBAC Groups (groups used for role-based access control) that exist in the Claude Enterprise tenant. Availability is restricted: only Claude Enterprise organizations can use the RBAC Groups API, so the endpoint does not serve other kinds of organizations.